"Come up with starting use cases for AI" is a 5-minute lesson in the Claude Academy course AI Fluency for Scientists (beta). It asks learners to answer three questions on their own before opening Claude. First, thinking about last week, which parts of the work do they wish took less time? Second, what would they do with unlimited time? Third, which parts do they want to keep doing themselves, whether because those parts need their judgment or because they want to keep their skills sharp?